Anthropic Interviewer was built to complement other Anthropic tools, such as the company's automated AI analysis tool. The two work differently. The automated AI analysis tool analyzes patterns within conversations with Claude, while Anthropic Interviewer, which runs on Claude Free, Pro and Max, conducts detailed user research interviews automatically and at scale.